**User profiles** is the Claude Console page that gives you the ID of a whole-application user profile, the one profile that covers an application for Enterprise Frontier Safeguards (EFS) on Claude Platform. Visit it after answering **No** to the Console's question about your end users with EFS selected, since that answer creates or selects the profile. Copy the ID there, then wait for Anthropic's approval.